**Q: My understanding is that the Eon plugin for Claude is only a connector, with no skills bundled. Is that correct?**

No. Besides the Eon connector, which connects to `mcp.eon.io`, the Eon plugin in the Claude marketplace includes five skills:

- `aws-onboarding`, for connecting AWS source accounts to the Eon platform.
- `backup-policy-creation`, for creating a backup policy in Eon.
- `cost-explorer-query`, for Eon customer questions about cloud-resource consumption.
- `gcp-onboarding`, for onboarding GCP cloud accounts to the Eon platform.
- `ransomware-remediation`, for investigating ransomware, malware, and data-anomaly findings on Eon-protected resources and building a remediation playbook.

Two of the five deal with bringing cloud accounts into Eon, while the other three cover policies, consumption, and recovery.